A banker or investor weighing an opportunity has to work through public filings, credit agreements, internal documents and structured data such as CRM information. To keep that analysis transparent, traceable and steerable, the finance AI company Hebbia places each answer in a separate cell of a grid. The answers come from Claude, which carries out each analytical step over hundreds of documents after Hebbia's meta-prompting has converted the user's plain-language request into prompts. The grid belongs to Matrix, Hebbia's product, as a July 2026 claude.com article describes it.